**What numbers should I look at to accept or reject a cost change on the Claude API? Just spend, right?**

Spend alone isn't enough. Re-run the eval that covers the traffic class the change touches, then read two figures side by side: pass rate and cost per task. Suppose a lower effort setting makes your ticket-classification calls cheaper and the classification eval shows accuracy slipping across repeated trials. That change has traded correct answers for money, so it isn't an optimization. Revert it and write down why it failed. Picking the right eval matters too: a change to classification traffic is judged by the classification eval, not by a run over some other path.